On a university's Linux compute cluster, Oluwaseun installs shared tools in a custom directory rather than the usual system paths. Researchers want to use Claude Code's sandbox, and he has been adding symlinks on every machine so that the two helper programs involved can be found.

Those programs are bubblewrap and socat. Claude Code 2.1.133, released May 7, 2026, added two managed settings that specify custom locations for their binaries: `sandbox.bwrapPath` for bubblewrap and `sandbox.socatPath` for socat. Both apply to Linux and WSL (Windows Subsystem for Linux). Since they are managed settings, Oluwaseun sets them as the administrator, giving each one the location of the matching binary in his tools directory. The cluster needs 2.1.133 or later, which `claude --version` shows.